**Worked Example: From a Client Meeting to Outreach with Zocks**

This example follows an advisory firm with several offices through the capabilities that Zocks, the AI assistant for financial advisors, describes in its Claude Marketplace listing.

*The meeting.* An advisor is due to meet a client. Zocks preps the advisor, takes detailed notes, updates the firm's systems, and drafts the follow-up. Zocks claims that the admin disappears across the whole firm, "not just for early adopters," and it frames the goal as making every advisor as productive as the firm's best.

*The life event.* Suppose the client mentions that she is about to retire. Client Signals is the Zocks feature that detects inheritances, job changes, and retirements from every conversation and flags them for outreach. Her retirement is the kind of event it is described as catching. The stated aim is to catch life events before clients leave, "so no household goes quiet unnoticed."

*The firm-wide search.* Later, the firm wants organic growth from its existing book, the clients it already serves. Zocks gives two sample searches for this:

- every client across the firm who received business sale proceeds this quarter and has had no review since
- every client who mentioned a friend going through a liquidity event

The output of such a search is practical: the firm hands each office a list to act on.